**Q: Am I right that the guideline step in the Brand Voice plugin lets me choose which inputs it works from? And what ends up in the guidelines?**

Yes. In Tribe AI's Brand Voice plugin for Claude Cowork, the Guideline Generation command can run by itself or with the inputs named after it:

```
/brand-voice:generate-guidelines
/brand-voice:generate-guidelines from the discovery report and these 3 PDFs
```

The discovery report is the output of the plugin's `/brand-voice:discover-brand` command. Guideline Generation synthesizes the materials into LLM-ready guidelines, meaning guidelines written for a language model to use. They contain voice pillars, tone parameters, a "We Are / We Are Not" framework that gives Claude a clear operating boundary, and terminology standards. According to the README, the terminology reflects real company language rather than aspirational copy.